Asking is necessary but not sufficient to get zero data retention for Claude on Microsoft Foundry. Anthropic limits the arrangement to eligible customers, and each request is subject to its approval. What such a customer receives is Legacy ZDR on Claude in Microsoft Foundry, Legacy ZDR being Anthropic's name for legacy zero data retention. It means prompts and responses are not held at rest once a response has gone back, with exceptions for legal compliance and for combating misuse.